**I'm writing my first MCP server. When is it allowed to ask the client for things, like an LLM completion or some input from the user?**

Under Model Context Protocol proposal SEP-2260 (created 2026-02-16, Final), it may ask only in association with a request that the client sent first. The rule covers three server-to-client requests: `sampling/createMessage` (LLM assistance), `elicitation/create` (additional user input) and `roots/list` (shared storage locations).

Typical moments are while your server is processing `tools/call`, `resources/read` or `prompts/get`. For example, if a client calls your tool and one piece of information is missing, the server can send `elicitation/create` as part of handling that call. SEP-2260 words this as a MUST. It records the design as accepted, so check the current MCP specification for later changes.